**Claude in Chrome doesn't work on my company laptop. Can Claude Code tell me whether an admin blocked it?**

Yes. Run `claude doctor`. Claude Code 2.1.353 gave that command a Claude in Chrome section, which shows when your organization's policy disables Claude in Chrome and names the policy key responsible.

The same release added two sandbox warnings to `claude doctor` on macOS and Linux. One flags Windows-style sandbox paths in your own settings. The other flags a managed `sandbox.enabled: false` that turns off your own sandbox setting, so you can see when a managed value is overriding what you configured.

```bash
claude doctor
```